mrkdwn is the name of Slack's own markup syntax, and it is not the same as standard Markdown. The `slack-messaging` skill in the partner-built Slack plugin (anthropics/knowledge-work-plugins) tells Claude to always use mrkdwn when composing Slack messages. One of the differences is bold text, which mrkdwn writes as `*text*` with single asterisks where Markdown writes `**bold**` with double ones.